**Message thread lifetime**

A message thread (beta) on the Claude Messages API holds a conversation on the server on a best-effort basis. It expires 5 minutes after its last request. Every response that the API stores restarts those 5 minutes, so an active loop keeps extending the window. The API deletes the thread no more than 1 hour after its last use.